**Validate External Key on Google Cloud (Anthropic managed)**

Validate External Key, the Claude API operation that checks an external key config against the customer's KMS (key management service), uses a different URL and credential on Google Cloud (Anthropic managed). The host is `claude.googleapis.com`, the path includes the project and `locations/global/claudeOrganization/invoke`, and the bearer token is a gcloud application-default access token instead of an Anthropic API key.

```bash
curl https://claude.googleapis.com/v1/projects/$ANTHROPIC_GOOGLE_CLOUD_PROJECT/locations/global/claudeOrganization/invoke/v1/organizations/external_keys/$EXTERNAL_KEY_ID/validate \
    -X POST \
    -H 'Content-Length: 0' \
    -H 'anthropic-version: 2026-10-21' \
    -H "Authorization: Bearer $(gcloud auth application-default print-access-token)"
```